# Troubleshooting: a first Claude call won't build in Go, Java or C#

When a first Messages API call to Claude Opus 5.6 fails to compile, compare the dependency and the identifiers with those of the Anthropic SDK for your language.

## Go: the package isn't found, or the result won't assign

Check that both the install command and the import end in `/v2`. Install with `go get github.com/anthropics/anthropic-sdk-go/v2`. Note also that `client.Messages.New` takes a context first and returns two values, a message and an error.

```go
client := anthropic.NewClient()
hello := anthropic.NewTextBlock("Hello, Claude")
params := anthropic.MessageNewParams{
	Model:     anthropic.ModelClaudeOpus5_6,
	MaxTokens: 1024,
	Messages:  []anthropic.MessageParam{anthropic.NewUserMessage(hello)},
}
message, err := client.Messages.New(context.TODO(), params)
if err != nil {
	log.Fatal(err)
}
fmt.Println(message.Content)
```

## Java: classes don't resolve

Confirm the dependency line, `implementation("com.anthropic:anthropic-java:3.27.0")`, and the three imports below. The client comes from `AnthropicOkHttpClient.fromEnv()`, and both `messages()` and `content()` are method calls that need parentheses.

```java
import com.anthropic.client.okhttp.AnthropicOkHttpClient;
import com.anthropic.models.messages.MessageCreateParams;
import com.anthropic.models.messages.Model;

static void main() {
    var client = AnthropicOkHttpClient.fromEnv();
    var message = client.messages().create(MessageCreateParams.builder()
        .model(Model.CLAUDE_OPUS_5_6)
        .maxTokens(1024)
        .addUserMessage("Hello, Claude")
        .build());
    IO.println(message.content());
}
```

## C#: a type or constant is unknown

Run `dotnet add package Anthropic`, then include both namespaces, `Anthropic` and `Anthropic.Models.Messages`. The model constant is `Model.ClaudeOpus5_6`, which is spelled differently from Java's all-capitals form. The call is awaited.

```csharp
using Anthropic;
using Anthropic.Models.Messages;

var client = new AnthropicClient();
var message = await client.Messages.Create(new()
{
    Model = Model.ClaudeOpus5_6,
    MaxTokens = 1024,
    Messages = [new UserMessageParam { Content = "Hello, Claude" }]
});
Console.WriteLine(message);
```